A release manager works on a codebase that changes daily. If an analysis says some handler is exposed, she needs to know which version of the code that statement describes, and that no other copy was pulled in.

The Default Attack Surface Reduction stage in the Claude Security plugin for Claude Code settles this in its first step, establishing the baseline. The stage is first in the attack-surface-analysis pipeline and receives no handoff from an earlier one. Claude is told that the target's code is the local checkout named in its starting instructions, and that it must fetch no code.

Claude must also record the pin given in those starting instructions. Every reachability claim is relative to that pin, so a statement that attackers can reach the handler applies to the pinned code.